For days, a developer at a packaging company has been waiting to hear back about a form he submitted for the team's internal quoting assistant. He recalls that after submitting, a message said the organization wasn't eligible yet.

No answer is coming. In Anthropic's Verification Portal, a submitted Enterprise Frontier Safeguards (EFS, in beta) application shows **In review** on its page. When a message says instead that the organization isn't eligible yet, the portal never sent the application, so no decision follows. Seeing **In review** is how he can confirm that a submission went through.

A different surprise can come before any submission. If the portal displays a button such as **Set up organizations** or **Accept terms** where the application would be, the company is already eligible. It skips applying and proceeds to the Finish setup step.